Trying a different compaction size for just one run of Claude Code does not require editing any saved configuration. Pass the size at startup, as in `claude --autocompact 500k`, and it applies to that launch only. The size from the `--autocompact` flag beats windows from all settings scopes, even managed settings, though it gives way to a `CLAUDE_CODE_AUTO_COMPACT_WINDOW` variable that Claude Code accepts as usable.